To build mock data for a museum's conversation browser, a front-end developer wrote each message as a speaker name plus one string. Real cloud Claude transcripts have more structure than that, and the fixtures should match them.

The Compliance API's remote session messages endpoint, available to Claude Enterprise organizations, returns messages in its `data` array shaped like this:

```json
{
  "id": "csev_01BcDeFgHjKmNpQrStUvWxY4",
  "role": "assistant",
  "created_at": "2026-07-01T17:04:06Z",
  "content": [
    {
      "type": "text",
      "text": "I'll start by reading the spreadsheet...",
      "truncated": false
    }
  ],
  "sent_by_user_id": null,
  "content_unavailable": false
}
```

`role` takes one of two values, `user` or `assistant`. `content` is an array of blocks rather than a string, and the blocks come in three types: `text`, `tool_use` for a tool call, and `tool_result` for what the tool returned. Alongside those, a message has `id`, `created_at`, `sent_by_user_id` and `content_unavailable`. The interface needs a renderer for each of the three block types.